# Claude for Financial Advisors: Purpose and Structure

Claude for Financial Advisors is a suite that Anthropic released for the people who give financial advice. It combines connectors and workflow skills, and it is designed to help with the research, prep and documentation tasks that fill an advisor's time and pull the advisor away from client-facing work.

## The problem Anthropic described

Anthropic supported the release with two outside findings. The first came from Kitces research: a typical advisory practice spends only a sixth of its time in client meetings. The remainder goes to the work around those meetings, which means piecing information together across systems in order to prepare, plan and document what was discussed.

The second finding came from EBRI's 2026 Retirement Confidence Survey, in which over four in 10 American workers said they don't know who to go to for good financial or retirement planning advice. Anthropic argued that time an advisor saves on prep and paperwork can go to a current client, or to a new household that the advisor doesn't yet have capacity to serve.

## The two components

A **connector** lets Claude access an outside provider. In this suite the providers are the custodians, asset managers and wealth technology providers that advisors rely on most, and the aim is for an advisor to work with a client's information in one place.

A **skill** uses the information that connectors supply to help with a specific task. Anthropic's examples are meeting prep, portfolio analysis and compliance checks. Anthropic describes the skills as always working in service of the advisor's own judgment and style.

The connectors therefore address the scattered systems in the Kitces finding, while the skills address the tasks performed with the gathered information.